In a collaborative fiction tool, a writer's request is occasionally declined. The developer's loop treats that reply like any other, saving it and carrying on from it, and she suspects that is wrong.

Her tool uses message threads, the Claude Messages API beta (`message-threads-2026-08-12`) that holds a conversation on the server. A reply with `stop_reason == "refusal"` means the thread should not be continued. The code clears the stored previous message id and returns before the turn reaches the history. In Python, inside the send function:

```python
if reply.stop_reason == "refusal":
    previous_id = None
    return reply
```

With `previous_id` cleared, the next turn goes out as a create request with the full history. On that turn, leave out or rephrase the refused messages. If the history ends with a pending `tool_use`, that call still needs its `tool_result`.